**Transcripts that run from one page to hundreds**

A meeting-notes service accepts whatever transcript a user uploads and passes it to Claude, so a single very long upload can cost far more than a typical one. The cost sits in input whose size nobody has capped. For that pattern, the Claude API lever is to measure each submission as it comes in and let the count govern admission, which is token counting used as an ingestion gate.